The bundling code in the `build-mcp-app` skill (`mcp-server-dev` plugin) reads `require.resolve("@modelcontextprotocol/ext-apps/app-with-deps")`, with `require` created by `createRequire(import.meta.url)`. A regex turns the file's trailing `export{...}` statement into a `globalThis.ExtApps={...}` object, mapping each `local as exported` entry to `exported:local`. The result is inserted into the widget HTML at the placeholder.

```typescript
import { readFileSync } from "node:fs";
import { createRequire } from "node:module";

const require = createRequire(import.meta.url);

const bundle = readFileSync(
  require.resolve("@modelcontextprotocol/ext-apps/app-with-deps"), "utf8",
).replace(/export\{([^}]+)\};?\s*$/, (_, body) =>
  "globalThis.ExtApps={" +
  body.split(",").map((p) => {
    const [local, exported] = p.split(" as ").map((s) => s.trim());
    return `${exported ?? local}:${local}`;
  }).join(",") + "};",
);

const pickerHtml = readFileSync("./widgets/picker.html", "utf8")
  .replace("/*__EXT_APPS_BUNDLE__*/", () => bundle);
```